macOS Keychain became the storage place for API keys in Claude Code 0.2.30, released on April 2, 2025. The change was marked as Mac-only, so it applied to Claude Code running on a Mac and to no other platform. An ANSI color theme for better terminal compatibility was the other item in that version.